To stop an executor model from consulting its advisor model partway through a Claude API conversation, send the next request without the beta advisor tool in `tools`. Past advice can stay in the messages, since the API keeps the historical `advisor_tool_result` blocks. This works only if every earlier advisor call has finished, with none pending. The API also has to be able to accept those old blocks, so keep sending the beta header that covers them, `advisor-tool-2026-03-01`. Thinking blocks in the history fall outside what that header covers.